**Web search in Claude**

Web search in Claude is on by default for Free, Pro, Max and Ultra plans. On Team and Enterprise plans it is off by default, and an admin can turn it on. It should be turned off when an answer needs to come only from the user's own documents. If the + menu has no web search toggle, the user should tell Claude in the prompt not to search.